**Q: Porting our workspace provisioning from Java to PHP, and later maybe C#. Can I paste the field names across unchanged?**

Only the storage names survive the move from Java to PHP. These are the fields for creating a customer-linked Enterprise Frontier Safeguards (EFS) workspace with the Admin API on Claude Platform:

| API field | Java | PHP | C# and Go |
| --- | --- | --- | --- |
| `user_profile_id` | `userProfileId` | `userProfileID` | `UserProfileID` |
| `safeguards_storage` | `safeguardsStorage` | `safeguardsStorage` | `SafeguardsStorage` |
| `transcripts_storage` | `transcriptsStorage` | `transcriptsStorage` | `TranscriptsStorage` |
| `external_key_id` | `externalKeyId` | `externalKeyID` | `ExternalKeyID` |

Java ends the two identifier fields in `Id`, while PHP writes `ID`. C# and Go also write `ID` and capitalize the first letter of every field. Set the key field only if you registered a customer key.